**Why Chat and Cowork appear together in Claude Desktop**

An admin who disabled Cowork in the past may find that current Claude Desktop versions show Chat and Cowork merged into a single experience anyway. That merged experience is enabled by default, and disabling it takes away Chat along with Cowork but leaves Code alone. One case is held back for a time: a setup with only Code enabled stays Code-only in the newest versions until December 17, 2026. The feature is called Unified Claude, and its layout is the one to use in training and screenshots for a migration from Claude Enterprise to a cloud provider.